**Fast mode on our current Claude model would blow through our cost ceiling per task. So it's off the table for latency testing, right?**

Not necessarily. Fast mode can join a model x effort x thinking sweep as a fourth axis in three situations: the cost limit per task admits it, someone wants to know what it buys, or it is paired with savings that could keep total cost per task within the limit. A smaller model is one such saving, so look at that pairing before ruling fast mode out.

If no pairing looks promising and nobody has asked what it buys, leave it untested. List it among the options as "not tried: above your cost limit", with its price from the Fast Mode documentation.